**Reusing a gateway's address for an authorization server in Claude Tag**

An address that belongs to a gateway connected in one of an organization's Claude Tag bundles can't be entered as an authorization server's token endpoint or **Issuer URL**. A gateway is a service of the organization that verifies Claude's identity token on every request. To reuse its address, the gateway's connection has to be deleted from its bundle first; otherwise the server's own addresses belong in those fields. The console flags the conflict with "That address is already connected as a gateway. Enter your authorization server's own addresses, or remove the gateway first."